**Q: I used QuickBooks for years and always cleaned out "Ask My Accountant" at month end. What's the thing to clean up in Xero?**

Look at bank lines that are still unreconciled at month end. The month-end-prep skill in Anthropic's Small Business plugin uses those as Xero's equivalent "needs attention" signal. An unreconciled line is money that moved but has not been matched to a bill, an invoice, or a spend/receive transaction. The QuickBooks categories you remember, such as "Uncategorized Expense" and "Ask My Accountant," do not arise in Xero, the skill's Xero reference explains, because Xero requires an account code at the point when a bank line is reconciled.